**Q: I've worked through the early chapters of Anthropic's startup guide. What comes after Launch, and how is my job supposed to change?**

In Anthropic's guide "The Founder's Playbook: Building an AI-Native Startup," the Scale stage follows the Idea, MVP (minimum viable product) and Launch stages. The guide says that at this point the founder's role re-centers from builder to public-facing executive. The product is still central, but the founder's own day-to-day work becomes increasingly about the company itself. Attention has to stretch to new activities such as analyst briefings and IPO (initial public offering) roadshows. The founder takes these on while also trying to keep the lean, AI-centered structural advantage that the startup has.